**A stored memory containing only a path**

The maintainer of a gardening-advice assistant seeds a Claude Managed Agents memory store using Anthropic's `ant` CLI. She passes `@./notes.txt` to `--content` on `beta:memory-stores:memories` and later finds that the entry holds the path instead of her planting notes.

The `@path` shorthand, which replaces a string with a file's contents, works in stdin bodies and structured flag values. On plain scalar flags it is not reliable. Some send the value exactly as written, including `--content` on `beta:memory-stores:memories` and `--system` on `beta:agents`.

To load a file into such a field, set the field in a stdin body instead of using its flag. Other values can stay as flags, since `ant` merges them with the body. For an agent's system prompt:

```sh
ant beta:agents create --name "Researcher" --model '{id: claude-sonnet-5-6}' <<'YAML'
system: "@./prompts/researcher.txt"
YAML
```